To keep conversation histories tidy, Andre planned to save only the text from each model response and to write a reply for every kind of block he saw. He is building a legal-research team in Python on the Messages API. The agent loop in the Claude Cookbook recipe "Multi-agent teams under latency pressure and budgets" works differently on both points. The response content, which can include thinking, goes into the history exactly as returned, with nothing filtered out. Only client-side `tool_use` blocks, the calls that the harness itself runs, need a `tool_result`. The recipe builds that reply from the tool call `block` and the handler's output `out`:

```python
return {"type": "tool_result", "tool_use_id": block.id, "content": out}
```

The `tool_use_id` field ties each result to the call it answers.